An IP paralegal learns from a colleague that a trademark renewal is coming due, yet no warning reached him from the tool meant to track such dates. He wants to know where the fault probably lies.

In the ip-legal plugin of Anthropic's claude-for-legal repository, that tracking belongs to the `ip-renewal-watcher` agent. According to the closing note in the plugin's cold-start-interview skill, the agent watches the portfolio register and flags upcoming renewal deadlines against the user's cadence. The register is the YAML list of registrations kept at `~/.claude/plugins/config/claude-for-legal/ip-legal/portfolio.yaml`, seeded during setup if the user shared a portfolio export or IP management system access.

The note's advice for a silent deadline is to "treat a missed flag as a register gap to close." Because the agent works from the register, the paralegal's next step is to check that mark's entry and fill in whatever is missing.